All that a parking-garage operator's backend learns from Anthropic's bucket notification is an event type, an ID beginning with `estrg_` and the organization. The developer needs to turn that into a status she can act on.

For the organization webhook events `external_storage.failed` and `external_storage.recovered` (Claude API, beta), the handler first returns `2xx`. It then gets the customer-owned storage bucket, which the Admin API calls External Storage, by putting the event's `data.id` in the path. The credential is an Admin API key or an `org:admin` token, and a beta header is required:

```http
GET /v1/organizations/external_storage/estrg_01SDCCSbTxrXDpWc1phhtcfK
anthropic-beta: efs-2026-10-01
```

This request doesn't test the bucket live. `status.healthy` tells whether it passed the latest check that reached a result, and `status.last_checked_at` gives the time of that check. Since Anthropic checks once a day, she shows both values together.